A developer maintains a chat-style coding helper on the Claude Agent SDK in streaming input mode, where one `query()` call carries many user turns and each turn emits its own result message. On turn nine the Claude Code process crashes, and the last result shows zeroed costs. She wants to salvage what the session had spent.

Her first move is to go back to the result from the turn before the crash. In streaming input mode that result holds the running total, so keeping the most recent good result in a variable lets her recover it.

This approach fails in two cases. One is when no result arrived before the crash. The other is when the previous turn was the `/clear` command itself, because that result covers only the reset. In either case she falls back to summing `usage` on assistant messages, counting each API response once.